`form-generation` and `plain-language-letters` are deprecated skills in the legal-clinic plugin (Claude for Law School Clinics) of Anthropic's claude-for-legal repository. Their folders remain under `skills/` for reference only:

```
│   ├── form-generation/               # deprecated → /draft (reference-only)
│   └── plain-language-letters/        # deprecated → /client-letter, /status client (reference-only)
```

The first points to `/draft`, the first-draft command. The second points to two commands, `/client-letter` and `/status client`.